**Q: Our best eval checks whether the router picked the right subagent. Can't we just use that to see if the single loop is better?**

No. The Baseline step of Anthropic's single-agent-loop-kit says a routing-accuracy eval, one that asks whether the right subagent got picked, should not be used to compare designs. The reason it gives is that a single loop has no route to grade: once one agent loads skills and tools on demand, there is no routing decision for that eval to score. You don't have to delete it, though. The step says to leave it as it is while there is a router. For the comparison itself, an end-to-end task-completion eval serves as the main metric.